# Reply to a forum question: "My Go session stopped at its cap. How do I restart it?"

> I run Claude Managed Agents (beta) from Go. A data-cleaning session that I created with a budget paused when it reached the cap. Is there a restart call?

You don't need one. Work that paused at the cap picks up automatically once you update the budget, and that holds for both available updates: replacing the cap or removing the budget. These updates are open to you because the session was created with a budget.

To replace the cap, set `MaxListCost`. That is the Go and C# name for `max_list_cost`, which Java and PHP write as `maxListCost`. The value counts cents, so "500" is $5. The number to beat is the session's consumed list cost, which the new cap must strictly exceed. The old cap is not the lower bound.

To remove the budget, Go has this form:

```go
Budget: param.NullStruct[anthropic.BetaManagedAgentsBudgetLimitParam]()
```

Think before sending it, because a removed budget cannot be put back on that session.

For readers who arrive here from other languages, the same one-way removal is `budget=None` in Python, `budget: null` in TypeScript and `budget: nil` in Ruby. C# assigns `Budget = null`. Java calls `.budget(Optional.empty())`, and Rust calls `.budget(Nullable::Null)`. PHP sends it as `requestOptions: ['extraBodyParams' => ['budget' => null]]`, and the CLI takes `--budget null`.